**Q: So here's my plan: 40 messages that my Claude-based router should escalate to a human, and the score is the percentage it escalates. Simple enough?**

Two changes are needed. First, the dataset should contain labeled positive and negative cases. Positives are messages that should be escalated; negatives are messages that shouldn't be. With positives only, a router that escalates everything scores 100%, and your eval never notices.

Second, once both kinds are labeled, don't collapse grading into a single pass-rate. Escalating too much and escalating too little are different failures, and one blended number can't tell you which is happening. For a classification task like this, report precision and recall on the positives, specificity on the negatives, and the false-positive rate separately, alongside overall accuracy.